**Workspace pairing (Claude Tag)**

A workspace pairing is the link between one Slack workspace, or one Slack Enterprise Grid, and a Claude organization. With the pairing in place, `@Claude` can run in that workspace or Grid. An organization does not start from zero when it manages pairings later, because its first pairing is created during Claude Tag setup. Further pairings are added afterward by connecting more Slack workspaces or a Grid.